**Uninstalling the Claude GitHub App**

The Claude GitHub App is shared by several Claude features, so removing the Claude Code GitHub Action does not always mean removing the app. Uninstall it only if it isn't in use for another Claude feature, such as Code Review (automatic review on every pull request) or web auto-fix. When it is no longer needed, the app is uninstalled in the repository or organization settings, under GitHub Apps.